A team points its Bedrock integration at Claude Platform on AWS from a fresh AWS account, and not a single call succeeds: each one returns a federation error. Nothing in its Amazon Bedrock setup covered this, because Bedrock works without the missing step. The fix is to enable outbound web identity federation, which is needed once per AWS account that is new to Claude Platform on AWS, ahead of the first request.